Authenticating telemetry exports from Claude Desktop no longer depended on static `otlpHeaders` after 2026-08-13, when v1.30096.1 gave third-party (3P) administrators two alternatives. One drew the collector headers from an executable that printed them as JSON, named in `otlpHeadersHelper`. The other borrowed the inference token of the signed-in user, selected by giving `otlpAuthMode` the value `inference-credential`.